`read:compliance_user_data` is the Compliance API scope needed to call List projects, one source of claude.ai project IDs for the beta project tag endpoints. A key that holds it can read every chat, file, and project in the organization. Because of that reach, the scope belongs on a separate key and should not be added to the key that sets project tags.